**Anthropic Java SDK 2.67.0 and 2.68.0: administration**

Version 2.67.0 of the Anthropic Java SDK (2026-09-30) made the Organization API endpoints generally available. It added several areas to the Admin API: Claude Enterprise analytics, spend limits, RBAC (role-based access control) groups and roles, per-user usage and cost reports, and Plugins and Plugin Marketplaces. It also allowed a plugin's org-wide installation setting to be removed. Version 2.68.0, released that same day, added the list spend limits endpoint.